**QuickDesign in auto mode: what shortcuts are still off limits?**

The QuickDesign skill names three things that Claude Code's auto mode doesn't permit around the plan summary shown ahead of a paid generation. Claude may not surface the plan after the bash call has already started, since the user then can't intervene before the spend. It may not skip the plan because "the brief was clear enough". And it may not compress the script, because the skill calls UGC without a script "a guaranteed regression". When the user supplied no quoted speech, Claude is told to draft a script and put it in the plan summary, so the user can read and correct it during the generation window.